`message_start`, `message_delta`, and `message_stop` are the message-level events that frame a Claude Messages API stream. The flow runs in this order:

1. `message_start` contains a `Message` object whose `content` is empty.
2. A series of content blocks follows.
3. One or more `message_delta` events indicate top-level changes to the final `Message` object.
4. A final `message_stop` event ends the flow.